# Code review: Windows launch script for Claude Code on Microsoft Foundry

The team's machines run native Windows with Git Bash installed. Sessions are routed to Microsoft Foundry through `CLAUDE_CODE_USE_FOUNDRY`, which is set elsewhere. The submitted PowerShell script:

```powershell
# PowerShell tool is on by default with Git Bash, nothing to set
$env:CLAUDE_CODE_TMPDIR = "D:\scratch"
claude
```

**Comment 1: the assumption about the default is wrong here.** With Git Bash on Windows, Claude Code's PowerShell tool is on by default for claude.ai and Console accounts, where `0` switches it off. Microsoft Foundry, Amazon Bedrock and Google Cloud's Agent Platform sessions need an explicit `1`:

```powershell
$env:CLAUDE_CODE_USE_POWERSHELL_TOOL = "1"
$env:CLAUDE_CODE_TMPDIR = "D:\scratch"
claude
```

Windows machines without Git Bash get the tool automatically. For colleagues on Linux, macOS or WSL, the same `1` enables it, and `pwsh` has to be on their `PATH`.

**Comment 2: `$TMPDIR` behaves as intended, with a condition.** On native Windows, a Bash command that references `$TMPDIR` gets the override when the shell doesn't set `$TMPDIR` itself. With no override it would get `%TEMP%`. Claude Code's own temp files use the override in every case. If this script is ported, note that on macOS and Linux a long override gives sandboxed Bash subprocesses a short fallback `$TMPDIR` under the system default, because overly long temp paths break some tools, and that unsandboxed commands inherit the shell's `$TMPDIR` when set.

**Comment 3: for the planned Google Cloud variant, pick the right name.** `CLAUDE_CODE_USE_VERTEX` selects Google Cloud's Agent Platform. `CLAUDE_CODE_USE_ANTHROPIC_GOOGLE_CLOUD` selects Claude Models on Google Cloud (Anthropic managed).